On a shared Linux server at a university library, one team already connects its catalog search to claude.ai from a folder called `mcp-tunnel`. A colleague wants to add a second deployment for the archives system on the same machine and is about to rerun the standard setup commands.

She should change the name first. The reference Docker Compose setup for an MCP tunnel in Claude Enterprise begins with this command:

```bash
mkdir -p mcp-tunnel/config && cd mcp-tunnel
```

If the host already runs a tunnel stack (the proxy and tunnel client containers) from a directory named `mcp-tunnel`, the new install needs a different install name. Reusing the name replaces the running stack's containers, and it can overwrite that stack's files. Checking for an existing `mcp-tunnel` stack before creating the directory keeps the catalog team's deployment intact.